Developers piloting agentic coding can look for repetitive workflows to automate, such as boilerplate generation, test creation and dependency updates. They can write custom slash commands for common tasks, with database migrations and feature scaffolding as examples, and record coding standards and project-specific context in CLAUDE.md files. Wrapper scripts for third-party tool authentication and a dedicated channel for troubleshooting and knowledge sharing complete the set. All five are pilot activities that Anthropic proposes in "How to scale agentic coding across your engineering organization."